**We run a small shop, and most of our customers message us on WhatsApp or Instagram instead of visiting the site. I assumed an Agent built with the Quickchat AI plugin for Claude could only run on the website itself. Is that right?**

No, the website is only one of the options. The Claude marketplace listing for Quickchat AI says the plugin can put a customer support AI Agent live on your site, WhatsApp, Discord, Telegram, Instagram, Slack or email. Both of the channels your customers use are on that list. Your website has a second role as well: it is what the plugin builds the Agent from, wherever the Agent ends up answering customers.